After a month with a tool that flagged dozens of imaginary problems, the developers at Hana's logistics startup stopped reading automated comments altogether. Hana asks whether any reviewer can hold back the remarks it isn't sure about.

The Code Review plugin from the Claude marketplace does this with a score. Each finding from its reviewer agents is rated on a confidence scale from 0 to 100, and only high-confidence issues are posted as comments on the pull request. The default threshold is 80, so a finding scored 65 would not appear, while one scored 92 would. According to the plugin's marketplace listing on claude.com, this filtering dramatically reduces false positives and review noise. If Hana wants a stricter or looser cutoff, she can change the threshold by editing the command configuration.